Say a script has fetched page one of a Claude Enterprise Spend Limits API listing for one user and then adds a second, sending `user_ids[]=user_01AbCdEfGh&user_ids[]=user_01JkLmNoPq` with the earlier cursor. The bracket notation is right, since list parameters repeat their name once per value. The cursor is wrong, because it was issued for other filters, and the reply is a 400: "cursor does not match current query parameters". Altering `period[]`, `status[]` or `actor_ids[]` has the same effect. Dropping the cursor and restarting from the first page fixes it.